**My Mac is on macOS 13. Can I use computer use in Claude Code? And on my newer Mac it declined to touch a particular app, which surprised me.**

Not on macOS 13 with version 2.1.339 or later. Claude Code 2.1.339 (December 7, 2026) changed computer use on macOS to require macOS 14 or later, so the older machine needs an OS upgrade first.

The refusal on your newer Mac may come from the other half of that change. The release made computer use refuse any app that is on the Claude desktop app's denied apps list. Check whether the app in question is on that list; if it is, Claude Code's computer use will decline to work with it.